Amara keeps a spreadsheet where she notes by hand which connector was switched on, who decided, and which colleagues were answered. She would like her script to fill those columns from the response.

A successful call to Approve Connector Request in the Claude Admin API supplies them. Every waiting member is approved, with the calling Admin API key recorded as `resolved_by` and one new `resolution_id` for the decision. Any Connector Request Block, the setting that stops members from asking for the connector, is removed. The returned Connector Request's `connector_id` holds the enabled Connector's ID.

```json
{
  "status": "approved",
  "connector_id": "mcpsrv_...",
  "resolution_id": "rsln_...",
  "resolved_by": { "type": "api_actor", "api_key_id": "apikey_..." }
}
```

These are selected fields only. The Connectors API is a beta for Claude Enterprise organizations, unavailable to Claude Platform (Claude Console) organizations or those with HIPAA readiness enabled.